A value of $1,234,567.89 in a TRES Finance report export should appear in the findings summary as $1.23M, an example of rounding large numbers sensibly. The figures themselves must be real numbers taken from the report data, not vague descriptions, and wherever an em-dash or en-dash would go, two hyphens (`--`) are used. All three instructions to Claude are style rules in the `tres-report-analyzer` skill of the TRES Finance plugin for Claude Code.